**Q: Could someone show a minimal Python example of setting up persistent memory, and tell me who reads the text fields?**

With Claude Managed Agents, persistent memory starts with a memory store (public beta):

```python
store = client.beta.memory_stores.create(
    name="Team Conventions",
    description="Coding conventions and past review decisions for this team.",
)
print(store.id)  # memstore_01Hx...
```

The returned object's `id` begins with `memstore_`, and that's the value you reference when attaching the store through a session's `resources[]`. As for readers, `description` is passed to the agent so it knows what the store contains. Write it for the model: state plainly what kind of information is inside, as the example does, in place of a label meant for your colleagues.